**Deciding what a documentary-script tool stores**

A documentary-script tool keeps its conversations server-side on Claude API message threads, and the team hopes to store nothing of its own except a message ID.

That plan loses work once requests also enable Resumable Messages, the beta (header `resumption-2026-10-08`) that lets a paused turn continue from a token. State is divided in two. The thread holds the complete blocks, while the resumption token is the application's to keep. The thread's copy doesn't last as long as the token either: its server storage expires long before the token does. So the tool should save three things itself: the token, the conversation, and the complete blocks of the paused turn. With those, it can still resume by sending the full conversation.